**Q: Saw "Mythos 5.1" mentioned next to "Fable 5.1". Two different models? Which one can I use, and how do the specs compare?**

They are two models that Anthropic launched together on September 1, 2026. Claude Fable 5.1 (`claude-fable-5-1`) was released as the successor to Claude Fable 5, aimed at long-running agentic coding, knowledge work, and research. Claude Mythos 5.1 (`claude-mythos-5-1`) was launched for Project Glasswing participants, so Claude Fable 5.1 is the one to look at if you aren't in that project.

The headline specs at launch matched: a 1M token context window by default, 128k max output tokens, and adaptive thinking that is always on. Both were priced at $10 / $50 USD per MTok (million tokens), the same as Claude Fable 5.